**Q: Our managed MCP server has a tool that returns files. What makes Claude Desktop on 3P save them so they can be opened, and is there a downside?**

Use `mcpFileDownloadsEnabled` ("Allow file downloads from managed MCP servers"), a boolean managed-configuration key available since version 19.28495.0. It saves the files that tools of managed MCP servers return, so that both Claude and the user can open them. It covers the `http` entries of `managedMcpServers`. Files come only from the server's host or from a host that sessions may reach, as set by `allowedEgressHosts`.

There is a downside. Claude reads files that the server chose, and a hostile server can hide instructions inside them.